**Writing unit tests for a function that omits thinking blocks. Which edge cases do people miss?**

Beyond checking that the kept blocks form an unbroken run, add two cases for preserved thinking, the Claude API's verification of replayed `thinking` blocks.

First, build a turn with two thinking blocks and nothing between them. The API checks such neighbors together, so your function must omit all of them or none. Write this test yourself, because the `prefix_diff.py` comparison script from Anthropic's preserved-thinking migration workflow does not test it.

Second, build a history in which an assistant turn contains a `tool_use` whose `tool_result` hasn't arrived. That turn should keep its thinking, so assert that the function leaves it alone even when asked to remove everything.